How much you want removed determines the way you sign out of the `ant` CLI for the Claude API, which keeps each sign-in under a profile. Dropping the stored credentials of the active profile takes only `ant auth logout`. To target one named profile, revoking its tokens on the server and deleting its credential, run `ant auth logout --profile` with the name. Clearing everything (tokens revoked on the server, all profiles and credentials removed, organization and workspace settings included) is the job of `ant auth logout --all`.